**Confirming that an updated Agent Proxy came back healthy**

Two results show that a restarted self-hosted Agent Proxy for Claude Code passed its post-update checks on the VM: an HTTP `200` inside roughly 30 seconds, and three check marks. The check marks belong on the lines `pinned version:`, `API:`, and `proxy on this machine`. The status code comes from `/readyz` on port 8081, and the lines come from `doctor`, run under the account and path in your systemd unit:

```bash
curl -s -o /dev/null -w '%{http_code}\n' http://127.0.0.1:8081/readyz
sudo -u agent-proxy -H /var/lib/agent-proxy/.local/bin/claude self-hosted-agent-proxy doctor --key-file /etc/agent-proxy/agent-proxy-key
```